Farah maintains an integration gateway that receives event POSTs from many MCP servers. A shared secret tells her a request is authentic, but she also wants to know which server sent it and to accept only senders she recognizes.

Optional server identity in the MCP Events extension (SEP-3415, created 2026-10-05, status Final) covers this. A server MAY sign webhook deliveries and verification POSTs with an asymmetric ed25519 key, using the Standard Webhooks `v1a,` signature, appended alongside the usual `v1,` HMAC signature rather than replacing it.

By checking `v1a,`, Farah's gateway can verify which server sent a delivery, enforce an allowlist of known servers, and stay protected if an HMAC secret leaks. Since the feature is optional, not every server will send it. Receivers that do not enforce server identity simply ignore the `v1a,` signature. The verifying public key must come from an origin the client already authenticates.